Bruno is a plugin listed in the Claude marketplace. It lets people work with their Bruno API collections from Claude, and its listing names four actions: discovering collections, inspecting them, editing them, and running them. The collections in question are the user's own, made up of requests, folders, and environments.